Retrieval Augmented Generation (RAG), which sends Claude only the relevant parts of a document, has a simpler alternative: extract all of the document's text and place it straight into the prompt together with the user's question. That option looks straightforward, but Claude has a hard limit on how much text it can process. A sufficiently long document may not fit at all.